Benedikt repairs bicycles and books appointments through a Live email address. To get Claude's help with his inbox, he was about to type his Microsoft login and password into the chat, assuming Claude would need them to get in.

He shouldn't, and doesn't need to. Claude's Microsoft 365 connector, an Anthropic-hosted integration, is the way to give Claude access. On Free, Pro, Max, and Ultra plans he chooses the personal account option, signs in to his Microsoft account, and consents for that account himself.

The connector doesn't see or store passwords. The credentials that keep the connection working are encrypted and managed by Anthropic's backend infrastructure. When Benedikt no longer wants the link, he disconnects it in Customize > Connectors and can remove the permission in his Microsoft account.